**Q: What does the tax-prep result actually look like if I haven't picked a special format?**

By default, the tax-prep skill in Anthropic's small-business plugin produces a visual artifact, which is the cover of the accountant packet rendered as an HTML page in the house style. The page opens with the not-tax-advice line, "Prepared for review by your accountant — not tax advice." The estimate appears as the lead stat tile together with its due date. The page also carries the assumptions table and the accountant checklist, laid out as rows. This HTML treatment applies to the cover, while the packet documents themselves keep their own formats.